**Output from the first request gets counted again in the fifth**

When one answer takes five requests, what Claude wrote in the first is counted as input by each of the four that follow. The number of requests isn't known in advance either, since a single turn can pause many times. Together, these two points mean a loop that continues for as long as tokens arrive may cost more than planned. The remedy is a limit for the turn, chosen and enforced by the application that uses Resumable Messages (beta on the Claude API, header `resumption-2026-10-08`).